Enforcing which MCP servers Claude Code users may or may not connect to calls for a managed settings source: the registry, an MDM profile, `managed-settings.json`, or server-managed settings. Permitted servers go under `allowedMcpServers` and blocked servers under `deniedMcpServers`. Claude Code accepts both keys in every settings scope, so where an administrator delivers them from is what turns the lists into enforced policy.